Five interviewers each take one focus when a larger company hires a mid-senior individual contributor (IC). The recruiter checks communication, baseline fit and logistics by phone screen, and the hiring manager probes scope, ownership and role-specific depth. A team member's peer interview examines collaboration and working style, a senior IC tests technical or domain depth through a skills or case exercise, and a skip-level or exec closes with a final or culture interview on values and long-term trajectory. Claude proposes this default, for confirmation, to undecided users of the job-post-builder skill in Anthropic's Small Business plugin.